`POST /v1/organizations/plugins/{plugin_id}/installation_settings/{target}` sets who can use an organization-owned plugin, either for the whole Claude Enterprise organization or for one group. It belongs to the installation settings resource of the Plugins API, along with a `GET` endpoint that reads the settings and a `DELETE` endpoint that removes one. Installation settings work normally while the organization's customer-managed encryption key is unavailable, unlike uploads and archive downloads, which return `400` during that time.